Grader error can make an improvement to a Claude app look larger than it is. The grader is the eval component that assigns scores, and its mistakes carry straight into the reported gain. One measured case shows the possible size of the effect: a win claimed at +9 points came to +3 once the outputs were re-graded. That figure comes from a single case, so a team measures the effect on its own eval.